**Q: An advertiser will ask me why their creative was rejected. With the Claude Cookbook content moderation pipeline, do I have to prompt Claude again for an explanation?**

No model call is needed. The Python rule engine in "Content policy enforcement with Claude" appends every assertion to a trace, along with its `all`/`any`/`not` structure. Call `.explain()` on the result to read it:

```python
print(evaluate(rules, fields, context).explain())
```

The output gives the decision, each assertion with its actual value, the rules that were out of scope, and the fields that could not be determined. This is one result from the guide's synthetic demo:

```
DECISION: FLAG
  ✗ [flag] bonus_cap_flag
      T  bonus_amount_usd gt 1000  (actual: 1500)
  – out of scope: nj_bonus_cap_block
```